**Format of `## When to invoke`**

`## When to invoke` is the part of a Claude Code agent's body that lists two to four representative scenarios as prose bullets, according to the triggering guide in the plugin-dev plugin's agent-development skill. Each bullet opens with a bold scenario name. It then describes in third person what just happened or what the user is asking for, and what the agent should do in response.

```markdown
## When to invoke

- **[Short scenario name].** [What the situation looks like — what just happened or what
  the user is asking for — and what the agent should do in response.]
- **[Short scenario name].** [Same.]
```